Homepage recommendations and search results were two further places for AI-written document descriptions, and they stood at different stages. Recommendations already included them and had shown improvements similar to the sign-up and subscription gains seen on document pages, while search integration was still being prepared. This was the status at Scribd, Inc., whose descriptions are generated by Claude, when Anthropic's case study was written.